Priya covers industrial stocks at a mid-sized fund. After each earnings report she juggles a release in one tab, a transcript in another, a valuation workbook and a slide deck, and she wants to know which Claude product should handle which part before tomorrow's portfolio manager meeting.

The work splits across three products. Claude Cowork comes first: it pulls the earnings release and call transcript through the S&P Global connector, reads her model from an attached folder, and cross-references the two. Claude for Excel comes second, because cell edits happen there with the workbook open. Claude for PowerPoint comes last, and that is where the page for the meeting gets built.

Priya carries a short brief from Cowork into Excel by pasting it. From Excel to PowerPoint the conversation carries over, so Claude already knows which cells she changed.